**`mcp-client-2026-09-15` and `mcp-client-2026-11-21`: pick one**

`mcp-client-2026-09-15` and `mcp-client-2026-11-21` are alternative beta headers for MCP connector requests on the Claude Messages API. Either one, sent alongside `inline-tools-2026-09-15`, lets a request add an MCP connector server after the conversation has started. A request should carry a single `mcp-client` header, never both, and you need to confirm that your platform accepts the version you choose. The feature is in beta and runs on models that support mid-conversation system messages, including `claude-opus-5-6`.

```python
betas=["inline-tools-2026-09-15", "mcp-client-2026-11-21"]
```